**Labeling a Managed Agents session**

Two kinds of label can be attached when a Claude Managed Agents session is created through `POST /v1/sessions` (beta). A name for people to read, 500 characters at most, belongs in `title`. Key-value data of the caller's own choosing belongs in `metadata`, where values are strings, a session holds no more than 16 pairs, a key cannot exceed 64 characters and a value cannot exceed 512. Either one may be left out.

```json
{
  "agent": "AGENT_ID",
  "environment_id": "ENVIRONMENT_ID",
  "metadata": {"ticket": "1042", "source": "scheduler"},
  "title": "Changelog draft"
}
```